**Q: Cognition's main focus?**

According to CEO Scott Wu, it is largely "the entire flow of how you work with and use a full remote agent." Cognition is the company behind Devin, an AI software engineer that works autonomously on tasks. Wu gave this answer in a Q&A with Anthropic, after explaining that he doesn't believe one product can cover all of code or all of software engineering. Cognition's question, he said, has always been which thing to narrow in on above all else and how to make it a best-in-the-world experience. The choice he described is the complete process by which a person works with and uses such an agent.